Major version 2 of the Anthropic Python SDK, which begins with release 2.0.0, brings Claude API version `2026-10-21` to Python applications. No earlier release of the `anthropic` package uses that API version. The SDK sends requests under the API version that was current when its major version was released, so an application adopts `2026-10-21` by upgrading the package to major version 2. After the upgrade, this check shows whether a 2.x release is running:

```python
import anthropic

print(anthropic.__version__)
```